**What is Chronograph GP in the Claude marketplace, and who is it meant for?**

Chronograph GP is a plugin listed in the Claude marketplace for GP teams in private capital. GP stands for general partner, the party that manages a fund. According to its listing, the plugin covers three areas of work: portfolio monitoring, valuations and analytics. It performs that work against the team's own data in Chronograph, so the analyses Claude produces with it concern the funds and portfolio companies that the team already tracks there.